The email lookup in Step 5 of Sign in with Claude (a beta service) runs when the ID token's `sub` claim, the user's identifier for your OAuth app, isn't yet stored on any account. Your back end searches existing accounts by the ID token's `email` claim, ignoring case, which requires the `email` scope. The database results are only candidates: your own code must compare each returned address with the claim. A database can match addresses that aren't actually the same, and accepting such a match could let a user into an account that belongs to another person.